**Which token counting errors concern the request body itself?**

*I'm writing a wrapper around Claude's token counter and want a branch for problems with the body, like encoding or size. What codes belong there, and do they share a status?*

Four codes from the Claude API's `POST /v1/messages/count_tokens` endpoint fit that branch, and they use two statuses:

| Error code | HTTP status |
|---|---|
| `request_body_encoding_invalid` | 400 |
| `request_body_encoding_unsupported` | 400 |
| `request_json_values_limit_exceeded` | 400 |
| `request_body_too_large_after_decoding` | 413 |

The one to watch is `request_body_too_large_after_decoding`, which arrives as a 413 while the other three arrive as 400s. In every case, the code is the value of `error.details.error_code` in the response body.